The Richpanel AI connector for Claude pulls support reports from the Richpanel helpdesk in a single request. Richpanel's listing names four measures: volume, first response, resolution time and CSAT (customer satisfaction). The connector can also compare Richpanel's AI against the human support team. The listing's own phrase for the feature is "Pull reports in one ask."